`memory_store_org_limit_exceeded` is the `error.type` on a Claude Managed Agents dream when the organization hit its memory-store cap while the pipeline was provisioning working storage. Two more values concern limits: `timeout` means the pipeline exceeded its runtime budget, and `input_memory_store_too_large` means the input store is over the pipeline's size limit. The value `internal_error` marks an unclassified pipeline failure. The documented list of dream errors is non-exhaustive, so other values can occur. Dreams are a research preview on the Claude API for curating agent memory stores.